A greenhouse controller streams replies from Claude Sonnet 5.6 and lets the model open vents through a tool marked `strict: true`. One night the log shows a vent command with half its arguments, followed by a broken stream. On other nights the client hangs up after ten quiet seconds.

The half-built command was a tool call that never finished. In a Claude API stream, the `content_block_stop` event marks a content block as complete. A tool call that lacks this event must be thrown away: the controller should neither run it nor send it back in the conversation. A stream like that can close with an `error` event, so the handler should expect one.

The hang-ups come from pacing. When Claude Sonnet 5.6 streams structured outputs or strict tool calls, output comes in larger pieces, and events can be up to 30 seconds apart. A ten-second idle timeout is too short and needs raising.